**Telling an access problem from a bad ID**

Nothing works: each call that your integration makes to the beta project tags endpoints of the Claude Admin API ends in `404`. Keep your key and headers unchanged and ask for the organization's list of tag keys. If that fails the same way, the endpoints themselves are out of reach. Look at whether `ce-project-tags-2026-10-09` goes out as the beta header, whether the key came from a parent organization instead of the one holding the projects, and whether project tags are available to your organization at all.